**State design practices for the UI State system**

UI state design in the email agent demo (anthropics/claude-agent-sdk-demos) follows four recommended practices: keep state flat and avoid deeply nested structures, use immutable updates that always replace entire state objects, define TypeScript interfaces for strong typing, and always provide sensible defaults as initial state. This template applies the interface and the defaults:

```typescript
interface MyState {
  items: Array<{ id: string; name: string }>;
  count: number;
}

export const config: UIStateTemplate<MyState> = {
  id: 'my_state',
  name: 'My State',
  description: 'Description of what this state represents',
  initialState: { items: [], count: 0 }
};
```